Rafael administers desktops for a chain of veterinary clinics. His cloud colleague has told him that their Claude models run in `us-east-1`, and he needs to know where Claude Desktop takes that piece of information.

It goes in `inferenceBedrockRegion`. In Claude Desktop on 3P, the app configured for third-party inference, this key is a string, available since version 1.2581.0, that sets the AWS region for the Bedrock runtime endpoint. The in-app configuration window labels it **AWS region**, and Rafael enters `us-east-1` there. The key is one of the three `inferenceBedrock*` keys that apply to the Bedrock Mantle provider, Amazon Bedrock's Anthropic-native API surface. With Mantle, the app reaches `bedrock-mantle.<region>.api.aws`, unless `inferenceBedrockBaseUrl` is set, in which case it reaches the host given in that key.